# Design note: health checks, rollbacks and timeouts for Claude apps gateway on Fargate

Claude apps gateway carries Claude Code traffic to Amazon Bedrock and keeps its store in Amazon RDS for PostgreSQL. In the ECS Fargate example, which illustrates customer-managed infrastructure and is not a supported production deployment, four settings govern how it behaves when something goes wrong or runs long.

**The health signal.** The Application Load Balancer's target group is created with `--protocol HTTP --port 8080 --target-type ip` and `--health-check-path /readyz`, so `GET /readyz` is the check that each task must pass.

**Bad deployments.** The ECS service enables a deployment circuit breaker, which rolls back a deployment whose tasks keep failing. It runs one task in private subnets with no public IP and a 60-second health check grace period. `$GW_SG` is the gateway's security group and `$TG_ARN` is the target group.

```bash
aws ecs create-service --cluster claude-gateway --service-name claude-gateway \
  --task-definition claude-gateway --desired-count 1 --launch-type FARGATE \
  --deployment-configuration "deploymentCircuitBreaker={enable=true,rollback=true}" \
  --health-check-grace-period-seconds 60 \
  --network-configuration "awsvpcConfiguration={subnets=[$(echo $PRIVATE_SUBNETS | tr ' ' ',')],securityGroups=[$GW_SG],assignPublicIp=DISABLED}" \
  --load-balancers "targetGroupArn=$TG_ARN,containerName=gateway,containerPort=8080"
```

**Short database outages.** An RDS failover briefly takes the database away. Setting `store.readiness_grace_seconds` in `gateway.yaml` keeps tasks passing `/readyz` through such an outage. This key belongs to the gateway and is separate from the ECS grace period flag above.

```yaml
store:
  postgres_url: ${GATEWAY_POSTGRES_URL}
  readiness_grace_seconds: 300
```

**Streaming connections.** The load balancer's idle timeout starts at 60 seconds. The example sets it to 3600 seconds so that it sits above the gateway's streaming keepalive:

```bash
aws elbv2 modify-load-balancer-attributes --load-balancer-arn "$ALB_ARN" \
  --attributes Key=idle_timeout.timeout_seconds,Value=3600
```